**Why creation counts stay exact over a date range**

An artifact or a project is created on one day only, so adding up daily creation counts cannot count the same item twice. For this reason, when a Claude Enterprise organization requests a date range from `GET /v1/organizations/analytics/users` by passing `starting_date`, the summed totals for claude.ai artifacts and projects created are exact figures and not estimates. The two fields with this property in `chat_metrics` are `distinct_artifacts_created_count` and `distinct_projects_created_count`. Reading them takes an API key with the `read:analytics` scope.